**Q: Adding Claude Tag to another Slack channel is just a convenience setting, right? Anyone at Anthropic can presumably invite the data bot wherever they like.**

No. Anthropic's data team treats channel membership as an access grant. Claude Tag, the foundation of its Slack data analytics agent, queries the warehouse as a service account rather than as the person asking, so adding it to a channel in effect gives that channel's members read access to whatever the agent can query. The team made this explicit in its process, as described in an August 13, 2026 article by Clement Peng and Lily Zhao: a data-team member is the one who adds Claude to a channel, and the data team owns the list of channels.